# Worked example: reading two raised spend limits in Terraform

Suppose a Claude Enterprise organization bills in USD and two of its members have per-user spend limits, which cap metered spend for a period. Both limits currently have an automatic raise, set when each member's spend-limit increase request was approved automatically. An administrator wants to manage them with the `anthropic_beta_spend_limit` resource of the Anthropic Terraform provider, now in public beta, and to know where each will land once Anthropic reverts it.

The resource can be imported by spend limit ID, so the administrator uses `terraform import` for each limit, following this pattern with that limit's resource address and ID:

```shell
terraform import anthropic_beta_spend_limit.example_beta_spend_limit '<spend_limit_id>'
```

The answer for each limit is in the read-only attribute `auto_raise.reverts_to`.

**First member.** This raise uses the `amount` variant, and the read-only String at `auto_raise.reverts_to.amount.amount` is "50000". That value is the per-user limit the member had before the automatic raise. Because it is a non-negative integer decimal string in the minor unit of the limit's `currency`, it counts cents here, and the earlier limit was $500.00. The revert restores that amount.

**Second member.** Here the variant is `inherited`, and the revert removes the limit so that an inherited one applies again. The administrator finds no number to read, since `auto_raise.reverts_to.inherited` has a nested schema with no attributes listed. Only the `amount` variant carries a member's earlier per-user amount.

Timing works the same way for both members. The raise expires at `auto_raise.expires_at`, the start of the limit's next period, but the limit keeps the raised amount until Anthropic reverts it some time later, so that datetime can be in the past.